**Q: I'm new to the code-modernization plugin. After a transform I saw a line reading "equivalence cases executed" followed by a number. Why isn't "tests passed" enough?**

A pass says little unless something actually ran. The plugin's `modernize-transform` command, which rewrites one legacy module in a target stack, tells Claude to count the cases that compare old and new behavior and report them in this form:

```
equivalence cases executed: N
```

The command's reasoning is that a run which executed zero cases proved nothing, and that "a suite that is green because everything skipped is not green." The count lets a reader tell a real pass from an empty one. The same executed-case count also goes into the module's `TRANSFORMATION_NOTES.md`.